A public health postdoc has decided that the usual ways of scoring research undervalue her project on an overlooked illness. Her advisor agrees but tells her that a committee will need a proper case, and she is unsure how to build one.

Anthropic's bio-research plugin sets out a four-step procedure in the Optimization Function Selection reference of its scientific-problem-selection skill. To propose an alternative metric, the scientist should:

1. Explain why standard metrics are insufficient.
2. Define the proposed metric clearly.
3. Provide a value creation index with two axes.
4. Show how the project scores on these axes.

The two-axis index matches the form of the skill's standard frameworks, such as invention, which asks "How much good?" against "For how many people?" So the postdoc states the gap first, writes a clear definition, names both axes, and then scores her project on each.